The Claude Code ROI Measurement Guide is a repository at https://github.com/anthropics/claude-code-monitoring-guide that explains how to measure return on investment for Claude Code. It covers telemetry setup, cost analysis, productivity metrics and automated reporting. The repository supplies ready-to-use Docker Compose configurations, setups for Prometheus and OpenTelemetry, and templates that generate productivity reports integrated with tools like Linear.